One parser can handle the responses to reading and to replacing an IP allowlist, because the Claude Admin API (beta) answers `GET` and `POST` on `/v1/organizations/ip_allowlist` with the same fields. The ranges arrive in `ip_ranges`, the list's identifier in `ip_ranges_version`, and the on or off state in `enforcement`. That last field varies with the state. An allowlist that is switched off shows `{ "type": "disabled" }`, and one that is switched on shows, for example:

```json
"enforcement": { "type": "enabled", "admin_access": { "type": "any_address" } }
```

The object identifies itself with `"type": "ip_allowlist"`.